**A slow request is not an API error (Claude, Rust)**

Code that inspects only API errors will miss requests that ran out of time, because the Claude API Rust SDK reports those two failures under different variants. A `match` on the result of a message request needs a dedicated arm for the timeout and can end with a catch-all that passes anything unhandled to the caller:

```rust
Err(CallError::Timeout(error)) => eprintln!("Timed out: {error}"),
Err(error) => return Err(error.into()),
```

Errors from the API arrive as `CallError::Api`; the variant for a timed-out request is `CallError::Timeout`.